During testing, a QA engineer clicks "Get Help" on a support page and waits for the code she is supposed to read out to the agent. Nothing appears, so the agent on the other end has nothing to type in.

In a Zoom Cobrowse session, that code is the PIN. It is generated and displayed to the customer, the customer shares it, and the agent enters it to see the customer's page. The customer support co-browsing guide in the partner-built Zoom plugin (GitHub repository anthropics/knowledge-work-plugins) lists "Customer can't see PIN" among its common issues. Its solution is to check that the `pincode_updated` event handler is properly attached.

She files the bug with that event name in the title and asks the developer to confirm that a handler for `pincode_updated` is really being attached.